The fsi-strip-profile skill, part of the investment-banking plugin in Anthropic's anthropics/financial-services repository, has two normalization rules for the financial data in a company profile. All amounts are converted to a consistent currency. The scale is also kept consistent: figures appear in $mm (millions of dollars) or $bn (billions of dollars) throughout, and the two are not mixed. Both rules belong to the skill's research and planning step.